# Worked Example: Repairing Authorization in a Zoom App

Suppose a developer is building a Zoom App behind an ngrok tunnel and meets a series of failures. Each diagnosis below comes from the Zoom Apps SDK troubleshooting guide in the Zoom plugin of Anthropic's knowledge-work-plugins repository.

At first `authorize()` doesn't work. The guide attributes this to the wrong OAuth flow, so the developer moves to In-Client OAuth, which pairs `authorize()` with `onAuthorized`.

The token exchange then returns HTTP 400. That status points to a wrong redirect URI, which has to match exactly in the Zoom Marketplace and in the code.

With tokens in hand, the developer notices that cookies are not persisting and sets `sameSite: 'none', secure: true`. CORS errors follow, caused by a backend URL mismatch, and the choice is between fetching from the same origin and configuring CORS. Had the app loaded in a browser but not in Zoom, the CSP headers would have needed `frame-ancestors 'self' zoom.us *.zoom.us`.

One API call now fails silently, the sign of a missing OAuth scope, which is added in Marketplace > Scopes tab. Another returns `PERMISSION_DENIED`, which calls for adding the missing item to both the `config()` capabilities and the Marketplace scopes. A failing `runRenderingContext` is cured by listing `'runRenderingContext'` among the `config()` capabilities.

Later the Zoom REST API answers 403 because the token has expired, and the developer implements refresh with `refresh_token`. Finally the working app stops altogether after the tunnel URL changes. All Marketplace URLs pointing at the tunnel domain, the home page and redirect URLs among them, need the new address.